**Q: Who can read the version history of memories? We use Anthropic's managed IAM policies on Claude Platform on AWS and I'd like to know what they expose.**

Any principal with `aws-external-anthropic:GetMemoryStore` can read it. That one action reaches a memory store's contents as well as its metadata:

```text
GET /v1/memory_stores/{id}
GET /v1/memory_stores/{id}/memories
GET /v1/memory_stores/{id}/memories/{id}
GET /v1/memory_stores/{id}/memory_versions
GET /v1/memory_stores/{id}/memory_versions/{id}
```

Three managed policies include it through their `Get*` wildcards: `AnthropicReadOnlyAccess`, `AnthropicInferenceAccess` and `AnthropicLimitedAccess`. A role holding any of them is authorized to read store metadata, all memories and the memory version history.